Amara trains models on a shared GPU server and wants Claude to work on code there from her laptop. She would rather not copy Google credentials onto the server or sign in again every hour.

Code sessions over SSH with in-app Google sign-in fit this. Her lab uses Claude Models on Google Cloud (Anthropic managed), and she signs in through **Sign in with Google Cloud** in Claude Desktop. In version 20.12914.0 or later, with **Google OAuth scopes** left empty or no wider than the default, Claude Desktop passes her access token to the SSH host and renews it. The token lasts an hour and gives access only to Claude on Google Cloud and to her name and email address.

The SSH user or a root user on the server can get that token, so the admin lists only trusted hosts in `sshHostAllowlist`.